**Q: I've handled the 400s for updating a Claude Tag bundle's plugins and figured that covered this endpoint's own errors. Are there others I should expect?**

There are six more, under two other statuses. The Claude API's beta Update Bundle Plugins endpoint for Claude Tag (`POST /v1/organizations/claude_tag/bundles/{bundle_id}/plugins`) has five error codes with HTTP status 403:

- `api_key_scope_missing`
- `claude_tag_writes_not_enabled`
- `compliance_configuration_restricted`
- `organization_level_scoped_api_key_required`
- `remote_sessions_not_enabled`

It also has one code with HTTP status 409, `slack_channel_set_up_settings_conflict`. Each of these appears as the value of `error.details.error_code` in the response body, the same field that carries the 400 codes. On top of its own codes, the endpoint can return the Claude API's general HTTP errors.